**Q: Does one person with server access do the whole MCP tunnel setup for Claude Enterprise, or does someone else have to be involved? Our platform team mostly runs Kubernetes, if that matters.**

The setup has two roles. An engineer deploys the tunnel stack on a Linux host with Docker Compose and runs the commands in bash or zsh. An Owner, meaning someone with the Owner or Primary Owner role, handles the steps in claude.ai, such as creating the tunnel and its tokens. Once the stack is deployed, your MCP servers are added as connectors.

Kubernetes does matter, because it changes the procedure. The Docker Compose path is for a Linux host or VM. For Kubernetes, set up the tunnel with Helm instead.